During testing of a library-catalog importer, Claude asks for a new shell after a script hangs. The developer's code replies "done" without touching anything, and the hung process keeps running.

When the bash tool on the Claude API sends `{"restart": true}`, the application has three things to do: kill the existing shell process, launch a new one, and return a `tool_result` block confirming that the restart took place. The replacement session begins clean. Its working directory no longer reflects earlier `cd` commands, previously set environment variables are gone, and any processes that were running have ended. For the importer, this means a variable exported before the restart must be set again, and a background process started earlier must be relaunched if later commands depend on it.